An event you verified months ago is not tested again by a run that reads only the latest stretch of the Activity Feed. To cover it, repeat verification on the copy you kept when you first verified it against the Access Transparency log (beta, Compliance API). For events a run does read a second time, both the log index and the rebuilt leaf bytes have to be identical to those seen at the original verification. This comparison is the re-check step of a verification run.